**On Windows, should a multi-org forceLoginOrgUUID be a multi-string registry value?**

*We need Claude Desktop to accept two organizations. It's a list, so REG_MULTI_SZ seems like the obvious type.*

Avoid REG_MULTI_SZ here. For Claude Desktop on Windows, Team and Enterprise administrators should create `forceLoginOrgUUID`, the policy key that requires a login to belong to a listed organization, as a plain string value (REG_SZ). Its data is the JSON text of the UUID array. This PowerShell command sets it machine-wide:

```powershell
New-ItemProperty -Path 'HKLM:\SOFTWARE\Policies\Claude' -Name forceLoginOrgUUID -PropertyType String -Value '["<uuid-1>","<uuid-2>"]' -Force
```

Swap in your organization UUIDs for the placeholders. The app reads the value when it launches, so quit and reopen Claude Desktop afterward.